**How Claude Code command hooks communicate**

Command hooks, the Claude Code hooks that run a shell command, communicate through stdout, stderr and exit codes only. They can't trigger `/` commands or tool calls. When a hook returns text via `additionalContext`, Claude Code injects it as a system reminder, and Claude reads that reminder as plain text. HTTP hooks, which POST event data to an endpoint, use the response body as their channel instead.